An application built on the TypeScript Agent SDK that needs to know which subagent produced some output has two routes. It can read `agent_id` and `parent_tool_use_id` from complete messages, or it can turn on `forwardSubagentText`, which makes a subagent's text and thinking arrive as complete messages. Partial stream events do not help here, since they cover only the main session. For that reason the `parent_tool_use_id` on a `"stream_event"` message, typed as `SDKPartialAssistantMessage`, is `null` every time.